The audience configured on the IAM OIDC identity provider in AWS, such as the URL of the GitLab instance, must also appear in the GitLab job that runs Claude Code on Amazon Bedrock. It is the value of `aud`:

```yaml
claude-bedrock:
  id_tokens:
    GITLAB_OIDC_TOKEN:
      aud: https://gitlab.example.com
```

From this declaration GitLab mints an OIDC token and hands it to the job under the name `GITLAB_OIDC_TOKEN`. In Claude Code GitLab CI/CD, a beta integration, the block responsible is `id_tokens:`.